**Spotting MCP servers claimed by the Desktop app or VS Code extension**

When the VS Code extension or the Desktop app starts a session and identifies an MCP server as its own, a hook written with the TypeScript Agent SDK can detect that. The hook input's `mcp_server` object, of type `McpServerProvenance`, then carries a flag set to `true`. The flag's type allows only `true` or `undefined`, never `false`. It is named `built_in` and needs Agent SDK v0.3.337 or newer.

```typescript
const claimedByHostApp = (s: McpServerProvenance) => s.built_in === true;
```